**Q: I assumed `compaction_control` was a one-time reset per tool-runner run. After it fires, am I back to unbounded context growth?**

No, it can fire repeatedly. SDK-based compaction in the Anthropic Python SDK (0.74.1 or later) monitors token usage per turn on the beta `client.beta.messages.tool_runner`. When usage exceeds `context_token_threshold`, it replaces the history with a summary. New tool calls and results then make the context grow again, and crossing the threshold again triggers another compaction.

In the November 24, 2025 Claude Cookbook tutorial "Automatic context compaction", the threshold was 5,000 tokens. Input restarted at 1,774 tokens on turn 17, just after the first compaction, and climbed to 4,914 tokens on turn 24. A second compaction happened at that point, within the same run.

For Opus 4.6, the recommendation is server-side compaction; the SDK approach suits older models or summarizing with a cheaper model.